A retired civil engineer in Surabaya holds a handful of shares listed in Jakarta and already uses Claude to draft letters. He wonders whether Claude could also look at Indonesian market figures and at the stocks he tracks, without him pasting numbers in by hand. The Invezgo plugin, listed in the Claude marketplace, is built for that link. It connects Claude to market data from the Indonesia Stock Exchange, known as IDX and also as Bursa Efek Indonesia or BEI. It reaches his own Invezgo portfolio and watchlist as well, so exchange data and personal holdings are available in the same conversation. He starts from the "Add to Claude" button on the marketplace page and signs in with OAuth. His Invezgo account must have an active ADVANCE, PRIME, MAX or ELITE plan.